Kenji has a sublease summary from the Claude API with tagged blocks such as `<parties involved>` and `<responsibilities>`. He started writing a separate string search for each tag and would prefer one function that handles them all.

The Claude Cookbook's summarization guide offers a short Python function built on a regular expression:

```python
import re

def parse_sections_regex(text):
    pattern = r"<(.*?)>(.*?)</\1>"
    matches = re.findall(pattern, text, re.DOTALL)
    parsed_sections = {}
    for tag, content in matches:
        items = [item.strip("- ").strip() for item in content.strip().split("\n") if item.strip()]
        parsed_sections[tag] = items
    return parsed_sections
```

The pattern captures each tag name along with the content up to its matching closing tag. The list comprehension splits that content into lines, skips blank ones and strips the bullet dashes. The result is a dictionary keyed by tag name, so `parsed_sections["parties involved"]` gives Kenji a list with one entry per bullet.